A freelance web consultant has installed the Zoom plugin from Anthropic's knowledge-work-plugins repository. He has used slash workflows such as `/start` and `/debug-zoom`, and he wonders how to call up the guidance on putting Zoom's chat assistant in a web page. That guidance is the `virtual-agent/web` skill, which is marked as not user-invocable. Its front matter lists trigger phrases instead:

```yaml
user-invocable: false
triggers:
  - "virtual agent web"
  - "zoomCampaignSdk"
  - "zcc-sdk"
  - "campaign embed"
  - "entry id"
  - "waitForReady"
  - "engagement_started"
```

There are seven triggers. Three are plain phrases: "virtual agent web", "campaign embed" and "entry id". The other four are identifiers: "zoomCampaignSdk", "zcc-sdk", "waitForReady" and "engagement_started". A question of his about a campaign embed or about `waitForReady` uses terms from this list.